**Across a multi-turn tool conversation, which arguments to `messages.create` actually vary from call to call?**

In Anthropic's Python inventory agent for the Claude API, just one does. Every request in every turn goes through a single `send()` function that makes this call:

```python
response = client.messages.create(
    model="claude-opus-5-6",
    max_tokens=16000,
    thinking={"type": "adaptive", "display": "summarized"},
    system=SYSTEM,
    tools=[get_record],
    messages=messages,
)
```

`SYSTEM` is a prompt asking Claude to reflect after each tool result, and `get_record` is the tool that fetches a product or supplier record by ID. Model, token limit, thinking configuration, system prompt and tools stay identical whether the call opens a question, returns tool results or starts a follow-up. The shared `messages` list is the only thing that grows.